# Design note: what a new version or an edit does to a Claude directory listing

A team that maintains a plugin bundle and an MCP connector in the Claude directory needs to know what changes for users when it ships an update. The statuses in the directory's developer portal answer this, and the answer depends on whether anything is live yet.

**A plugin bundle that is already Published.** One version is live, and a newer version that doesn't pass has no effect on it. The status card follows the newer version as well, reporting for example that it's being scanned, waiting with a reviewer, or not passing. Nobody has to act unless the card names a newer version that needs changes.

**A plugin bundle showing Needs changes.** Either the newest version didn't pass or the scanner was unable to fetch or accept the plugin. The team finds what to change on the plugin's page, pushes a fix, and resubmits.

**An MCP connector that is already Published.** Submitting an edit doesn't take the connector down. The live listing stays until the edit is approved, and the card says whether the edit is in review.

**An MCP connector that is only Approved.** No listing is in the directory yet. It goes live when someone who can edit the listing selects **Publish**, and an edit made before that point returns the listing to draft for another review. The team therefore chooses between publishing the approved listing now and editing first, which means waiting for another review.